Anthropic does not send Claude conversations to crisis helplines or to the safety plan tool that Koko provides. Interactions with Claude remain with Anthropic. Helpline personnel have no access to your messages, your account information or anything else related to your use of Claude, and the same holds for the safety plan. Both resources come from organizations that are separate from Anthropic.